# How block boundaries set citation precision in Claude API search results

In the Claude Messages API, a `search_result` content block passes your own retrieved content to Claude so that answers can cite it by source and title. The block's `content` field is an array, and it may hold more than one text block. One page of API documentation could be sent as three topical pieces that share a single `source` and `title`:

```json
{
  "type": "search_result",
  "source": "https://docs.company.com/api-guide",
  "title": "API Documentation",
  "content": [
    { "type": "text", "text": "Authentication: All API requests require an API key." },
    { "type": "text", "text": "Rate Limits: The API allows 1000 requests per hour per key." },
    { "type": "text", "text": "Error Handling: The API returns standard HTTP status codes." }
  ],
  "citations": { "enabled": true }
}
```

A citation of this result has the type `search_result_location`. Two of its fields, `start_block_index` and `end_block_index`, mark which elements of the `content` array the citation spans. The `cited_text` field reproduces the text of exactly those elements.

Counting begins at zero, and the end index points one position past the last cited block. A citation that covers only the rate limits sentence, which is the second element, therefore looks like this:

```json
{
  "type": "search_result_location",
  "cited_text": "Rate Limits: The API allows 1000 requests per hour per key.",
  "source": "https://docs.company.com/api-guide",
  "title": "API Documentation",
  "search_result_index": 0,
  "start_block_index": 1,
  "end_block_index": 2
}
```

Because a citation covers whole blocks, the way you divide the content decides how narrow a citation can be. Small blocks with one topic each give Claude finer boundaries to cite. In the example, the authentication and error handling sentences stay out of the rate limits citation because they live in blocks of their own.